A user profile delete on Claude Platform (`DELETE /v1/user_profiles/{id}`) has a limited reach. It removes the profile you created for an end customer and the details you supplied, but two kinds of things stay. Anthropic keeps its trust and safety records about that user profile ID. Your workspaces also remain, together with the data stored in them, such as files and message batch results.